# Design note: API-started sessions and the self-hosted Claude Managed Agents console

**Context.** An application starts sessions on a self-hosted Claude Managed Agents server through the API, using the server API key. Engineers want to inspect those sessions in the console, the webpage at the server's API address where people create agents, run sessions, and manage environments, credential vaults, memory stores, and skills without an SDK or CLI.

**What the console offers.** Sessions that began outside the browser can be opened in it. A person selects **Sessions** in the sidebar and then picks one, provided that their role lets them see it.

**The constraint.** Visibility follows the role, in the console as in the API.

| Role | Environments | Agents, sessions, vaults, memory stores, skills |
| --- | --- | --- |
| Administrator | All | All |
| `developer` or `user` | All | Only those created under the person's own sign-in |

Because the application uses the server API key, its agents and sessions show up for administrators only. An engineer with the `developer` role won't find them under **Sessions**.

**Option 1: keep the console.** It is served by default. Administrators inspect the application's sessions, and developers use the console for their own agents.

**Option 2: run the server without a console.** If nobody needs the browser view, add this to the settings file, creating the `console` section if it's missing, and restart the servers:

```yaml
console:
  serve: false
```

The application is unaffected, since agents and sessions keep working through the API.

**Decision.** The team chose option 1, because its administrators want to open the application's sessions in a browser.